When responsive layout problems are spread over several stylesheets, or touch a whole application, the work involves reading the project's file structure, finding the viewport-specific faults in each file, and proposing fixes that keep the current architecture intact. Anthropic assigns this job to Claude Code rather than to browser-based tools. Its article "Build responsive web layouts", dated October 10, 2025, calls the command-line tool a systematic refactoring partner for existing codebases in exactly this situation.